Proposal-builder, in Anthropic's small-business plugin, tells Claude not to invent a comparable job when a proposal line has none. Claude leaves a placeholder, says exactly what is needed and builds the rest of the proposal around it:

```
Line 3 — Controls integration:  $______

I have no comparable for controls work in your history and no rate card entry.
Everything else is priced and ready. Give me a number for this line and the
proposal is done.
```

The skill calls this a five-second ask, whereas a made-up figure must be noticed, distrusted and replaced, and might not be caught.